**`thinking-token-count` and `usage.output_tokens_details` in the Anthropic PHP SDK**

`thinking-token-count` is a beta that provides estimated tokens in thinking block deltas when streaming. The Anthropic PHP SDK added support for it in version 0.24.0, dated 2026-05-21. The next release, version 0.25.0 (2026-05-28), added support for mid-conversation system blocks and for the `usage.output_tokens_details` field.